**My Word reports are full of diagrams and screenshots. Should I still extract the text before sending them to Claude?**

For a .docx that contains images, convert it to PDF first. Plain text conversion is the usual approach for Word files, because the Messages API `document` block doesn't accept .docx, but Claude's PDF support has built-in image parsing. The PDF route also lets you use citations from the document.

After converting, you can upload the PDF through the Claude Files API as `application/pdf` and reference it with citations enabled:

```json
{
  "type": "document",
  "source": {
    "type": "file",
    "file_id": "file_011CNha8iCJcU1wXNR6q4V8w"
  },
  "citations": { "enabled": true }
}
```

The `citations` field is optional, so include it when you want citations switched on.